"It ran yesterday, and all I changed was the consultant." A developer of a wedding seating planner uses Claude Haiku 5.5 for the work and just switched the model it consults to Claude Opus 5.6. The pairing is valid, yet requests now fail.

Data retention is the thing to check. In Claude Platform's advisor tool (beta), the executor does the task and the advisor supplies guidance mid-generation. Claude Opus 5.6 is a Covered Model, and Covered Models require 30-day data retention unless the organization qualifies to use them with zero data retention. That rule reaches the advisor role too, so it applies even though Opus 5.6 appears only in the tool definition's `model` field. When the organization or workspace falls short of the requirement, the request fails. The developer can meet the requirement or name `claude-opus-5-5`, which isn't a Covered Model.